Marcus blocked a package-install command in his Claude Code mod with the one-word message "Blocked", thinking of it as a label for himself. He now wants Claude to know what it should do next.

That message goes to Claude. When a `tool.call` hook returns `{ deny: '...' }` without calling `next`, the command doesn't run, no permission prompt appears, and Claude reads the `deny` text. It works best as an instruction Claude can act on:

```javascript
on('tool.call', { tool: ['Bash', 'Monitor'] }, async ($, e, next) => {
  if (/npm install/.test(e.command ?? '')) {
    return { deny: 'Do not add packages in this project. Use the libraries already installed.' }
  }
  return next(e)
})
```

The matcher lists Bash and Monitor because either tool can run shell commands. Mods that run on Windows or with the PowerShell tool turned on need `'PowerShell'` there too.